Claude's first version of a dashboard or presentation works best as a foundation for iterative refinement. The initial output sets up the structure and design, and opportunities for improvement show up once the user works with the real files. Specific requests drive the next round, for example "Tighten the spacing on the trend analysis tab," "Add a chart showing donor acquisition cost over time," or "Include margin notes explaining what each metric means." Each round of targeted feedback makes the result more polished.